**URL mode elicitation: version of origin**

URL mode elicitation is the Model Context Protocol (MCP) feature that lets a server send a user to an external URL for an interaction that must not pass through the MCP client. It first appeared in the `2025-11-25` version of the MCP specification. The 2026-07-28 specification still carries a caution about it: future protocol revisions may change both its design and its implementation.